**Keeping hooks that live in settings files**

Shell command hooks stored in settings files are loaded by the Claude Agent SDK when `query()` runs with its default options. To have them continue working after you customize which settings sources are used, include the one that holds the hooks. The option in question is named `setting_sources` in Python and `settingSources` in TypeScript.